**Archive a Vault (Claude API, beta)**

Archive a Vault is a beta endpoint of the Claude API. It archives one vault, which is an object that stores credentials for agents to use during sessions. The HTTP method is POST, and the path names the vault by its identifier and ends in `/archive`:

```
POST /v1/vaults/{vault_id}/archive
```

The caller replaces `{vault_id}` with the unique identifier of the vault being archived.